# Code review: Claude apps gateway config for Cloud Run

A teammate submitted this `gateway.yaml` fragment for a Claude apps gateway on Cloud Run:

```yaml
listen:
  port: ${PORT}
  public_url: https://my-gateway.run.app
```

**`port` is fine.** Omitting the line would also work, since `listen.port` defaults to `8080` and Cloud Run's default `PORT` is the same number.

**`public_url` blocks the merge.** A `*.run.app` hostname resolves to a public address, and `/login` in Claude Code rejects public addresses. Put an internal load balancer in front of the service and use its `https://` origin:

```yaml
listen:
  port: ${PORT}
  public_url: https://gateway.internal.example.com
```

The original value is acceptable only if our network resolves `*.run.app` privately, which takes Private Service Connect plus a Cloud DNS private zone. Please confirm whether we have that before keeping it.

**Service settings are missing from the change.** Mount this file as a secret volume. Set `min-instances: 1` as well, so that the first request does not hit a cold OIDC discovery, the step in which the gateway reads the identity provider's configuration.

**Watch for one audit event after deployment.** While `access_control.allow_cidrs` is empty, the gateway emits `access.public_client` for the first request per process that comes from a public address, and records that client IP. The request is not blocked and is served normally. Treat the event as a warning that the public internet may be able to reach the gateway.